> Interrupted the agent, got `end_turn`, no runs open. Done?

No. In Claude Managed Agents (beta), an idle that your own interrupt produced says only that the agent's turn was stopped. It is no evidence that the work behind the session's workflow runs (the background executions of agent-written programs) is complete, even though the stop reason reads `end_turn`.

Once you have sent `user.interrupt`, disregard idles until you send either a `user.message` or a `user.define_outcome`. An idle that follows one of those two events can count again. It still has to meet the ordinary test: every run you saw created has its `workflow_run.status_ended`, and the `session.status_idle` with `end_turn` arrives after that. A flag that you set on interrupt and clear on your next send is enough to track this.